A museum-shop team has years of staff-written gift descriptions and wants to know whether drafts from the Claude API measure up. Their judge prompt has two headings, "Human version" and "AI version", and the first wins almost every time.

Those headings invite label deference: an LLM judge, a model used to score outputs, deferring to the label on a response when it should be assessing the text. In an eval, the judge should not be told which response is the "reference", the "baseline" or the "human" one.

The developer strips the headings and presents both descriptions under neutral labels such as A and B. The record of which text came from staff stays in the eval's own code, outside the judge's prompt, and is used only to tally results once the verdicts are back.